# How to store the setup token for an MCP tunnel on Kubernetes

This procedure is for a Claude Enterprise MCP tunnel deployed from Anthropic's Helm chart with the setup token option. A setup token comes from an Owner in claude.ai. The stack's setup component uses it to add a certificate authority (CA) to the tunnel through the tunnel certificate API, which is in beta. The commands run in bash or zsh and assume that the install and its namespace are both named `mcp-tunnel`.

**1. Select the option.** In `values.yaml`, the `certificates` block names the Secret that holds the token:

```yaml
certificates:
  setupTokenSecret: tunnel-setup
```

The other two options use different keys in this block: `caSecret: tunnel-ca` for your own CA, and `serverCertSecret: tunnel-tls` for your own server certificate.

**2. Create the Secret.** Remove any old copy, then paste the token at the silent prompt:

```bash
kubectl -n mcp-tunnel delete secret tunnel-setup --ignore-not-found
(
  printf 'Setup token: '; read -rs TOKEN; echo
  [ -n "$TOKEN" ] && printf %s "$TOKEN" |
    kubectl -n mcp-tunnel create secret generic tunnel-setup \
      --from-file=setup-token=/dev/stdin
)
```

The token is stored under the key `setup-token`. On success, `kubectl` prints `secret/tunnel-setup created`. If you press Enter without pasting anything, the `[ -n "$TOKEN" ]` test stops the create command from running.

**3. Know what the install writes.** The setup component is the first thing that the install runs. It saves its CA, along with the proxy's server certificate, in a Secret called `mcp-tunnel`. The CA key is therefore visible to everyone who can read Secrets in that namespace.

**4. Adapt before you deploy.** Anthropic's deployment steps are a reference, and you are responsible for adjusting them to meet your organization's security requirements. Who can read the namespace's Secrets is one item to review.